Claude Duet, Anthropic's agent that acts on a user's behalf, is designed to ask permission before important actions such as sending a potentially sensitive message, paying for something or deleting anything. It shows the action, the destination and the content, including every recipient, and then waits for the user to approve. The request appears as an approval card. According to Anthropic, that card sits outside the model, so nothing the agent reads can answer it.